`block_binding` is the part of the Claude API's `thinking` parameter that holds `prefix_mismatch_behavior` (beta header `thinking-binding-controls-2026-08-01`). On Claude Sonnet 5.5 and Claude Haiku 5.5 it works only together with `thinking: {"type": "adaptive"}`. Under any other thinking setting on those two models, a developer keeping turns after compaction has two options. One is to make sure every condition for valid kept thinking holds, such as unchanged `system` and `tools`. The other is to remove the `thinking` and `redacted_thinking` blocks from the kept turns.